# The outcomes of `$.ui.notify`

In a Claude Code mod, the JavaScript call `$.ui.notify(text)` sends a terminal notification through the channel in the user's `preferredNotifChannel` setting. Unlike `$.ui.status`, `$.ui.toast` and `$.ui.log`, it gives an answer, and that answer takes one of three forms.

## Sent

The result `{ isSent: true, channel }` says that the channel wrote the notification to the terminal. `channel` holds the setting's value, such as `kitty`. With `terminal_bell`, the bell rings and no text or title appears. Terminals don't report whether they showed a notification, so the user may not have seen it.

## Not sent

The call resolves to `{ isSent: false, reason }` with one of four reasons:

* `disabled`: `preferredNotifChannel` is `notifications_disabled`.
* `no-channel`: the setting is `auto`, and the terminal offers no notification that Claude Code can send.
* `refused`: another mod's `ui.notify` hook answered in Claude Code's place and sent nothing.
* `no-surface`: the session has no terminal, as in a `-p` run, the Agent SDK, the desktop app, the VS Code extension or a cloud session. Calls made before the session starts, while the mod is loading, or while Claude Code is exiting get the same reason.

## Rejected

The promise rejects when `text` isn't a string, when another mod's `ui.notify` hook returns `{ deny }`, or when the write to the terminal fails.

## What runs alongside

A call that reaches a running session triggers the user's `Notification` hooks with the type `plugin_notification`. This holds even for a `disabled` answer and for a session without a terminal. The two timing cases of `no-surface` differ, because no hook runs before the session starts or during exit. The hook that made the call is excluded from the run, so a `classic.Notification` hook that notifies isn't invoked again for its own notification.